With a two-hour maintenance window booked, an operations engineer at a car-rental company needs a checklist for letting staff reach the damage-assessment agents with their work accounts. For a self-hosted Claude Managed Agents server, this is single sign-on, and it takes three steps:

1. Register the server as an API in the OpenID Connect identity provider, using an identifier such as `api://cma-server`, and have clients request tokens for it.
2. List the provider under `auth.issuers` in the server's settings file.
3. Restart the servers.

To confirm that it worked, call any route that accepts the server API key, sending the token in this header:

```
Authorization: Bearer <token>
```

Then read the server log. Each request that a token authenticated is logged with `auth=oidc`, the issuer's `name`, and the caller's subject as `sub=`.